**Q: I assumed I have to call each skill in Anthropic's HR Plugin by name, the way I do with slash commands. Correct?**

That's not how skills work in this plugin. In Anthropic's HR Plugin, slash commands are the explicit workflows you invoke, while skills are domain knowledge that Claude uses automatically when relevant. The plugin includes six skills:

- `recruiting-pipeline`
- `employee-handbook`
- `compensation-benchmarking`
- `org-planning`
- `people-analytics`
- `interview-prep`

For example, asking "What's our parental leave policy?" in plain language triggers `employee-handbook` without any command. Like the commands, every skill works without integrations.